**The orchestrator grace period and the Claude apps gateway**

The grace period, `terminationGracePeriodSeconds` on Kubernetes and `stopTimeout` on Amazon ECS, defaults to 30 seconds on both platforms. For the Claude apps gateway it must be at least 5 seconds longer than the drain window, the time open requests get to finish after `SIGTERM` (25 seconds by default, gateway v2.1.274 or later). If it is shorter, the orchestrator kills the gateway before the drain finishes. On Kubernetes, add the duration of any `preStop` hook too, since the grace period starts counting before the hook runs.